mAP, precision, recall and confusion matrices are the measures available for judging results after a Zoo model has been run for detection, classification or segmentation. Both the running and the evaluating fall to the model skills of one listing in the Claude plugin marketplace, the FiftyOne plugin, which uses Voxel51's open-source FiftyOne platform for computer vision.